An IT administrator for a hotel group is scripting the full life of the Zoom Phone call queues behind the reservation lines: set one up, inspect it, change it and remove it. He planned to use the `:master` form of every OAuth scope, and one step does not fit that plan.

The granular scopes reference in the partner-built Zoom plugin (anthropics/knowledge-work-plugins) lists `phone:write:call_queue` for Create a call queue, `phone:read:call_queue` for Get call queue details and `phone:delete:call_queue` for Delete a call queue, each with an `:admin` or `:master` suffix. Update call queue details is the exception. Its single row is:

```
phone:update:call_queue:admin
```

No `:master` scope is listed for that endpoint. He can plan creation, reading and deletion around either suffix, but for the update step the reference gives him only the `:admin` string.